**Q: If the estate brief turns up several High flags for one household, how does Claude decide which goes on top? And do accounts it couldn't check just drop off the list?**

The estate-and-tax-brief skill in Anthropic's Claude for Financial Advisors plugin tells Claude to use judgment on dollar size and consequence within each priority tier. Its illustration is a $50k titling gap and a $5M unfunded trust: both are "High" by category, yet the advisor should see the larger one first. Accounts that couldn't be checked do not drop off. When a comparison can't be made for an account or trust because the estate-plan data or the account data is missing, the skill directs Claude to say so explicitly rather than omit the item silently.